In a C# app for tabletop-game designers, Claude Sonnet 5.6 is checking a rulebook for contradictions when the designer uploads two expansion booklets and asks for those to be covered too. The token allowance set at the start was sized for one book.

The allowance is a task budget, an advisory token figure for a full agentic loop, and it can change partway through a task. On the next request, the app sets a new `task_budget` in the top-level `output_config`. The C# and Go SDKs name these `TaskBudget` and `OutputConfig`, and the Java and PHP SDKs name them `taskBudget` and `outputConfig`.

```json
{"output_config": {"task_budget": {"type": "tokens", "total": 150000}}}
```

The feature is in beta on the Messages API for supported models and needs the `task-budgets-2026-03-13` header. The budget is part of the rendered prompt, so the new value does not match prompt cache entries created under the old one.